Halfway through closing his own Claude account, Wei, an operations analyst, hesitated. He doesn't want his old conversations in his company's Claude Enterprise workspace, but he'd like a copy for himself. He also wonders whether asking for one keeps the account alive.

Wei had chosen "Start fresh" from his organization account under Settings > Account > Close your personal account, the path for Team or Enterprise members that moves no work. The next step offers two choices. "Download your data" gets him a copy of his chats, projects, and memory, without the original files he uploaded. "Delete your data" skips the copy.

Neither choice keeps the account open. In both cases the personal account closes and its data will be deleted per Anthropic's data retention practices. Wei should pick "Download your data" if it appears; if it doesn't, no download is available for his account.